Printed fingerprints alone can understate which certificate authorities (CAs) a Claude Enterprise MCP tunnel's proxies are serving. A proxy, perhaps on an added host, might still serve an old server certificate after a CA replacement failed or is unfinished, or after a CA was lost; then the old fingerprint comes from the team's records. A team that returned to its old CA may have a proxy serving a certificate from the new one; then the new fingerprint joins the list. The engineer makes these additions to the leak check's expected-CA list with the Owner's help.